**Reading versus analyzing: two destinations for a Claude Files API upload**

A text-based file sent to the Claude Messages API can be read as text, or it can be handed to the code execution tool for analysis as data. For a file stored with the Files API, the content block type expresses that choice.

Reading uses the `document` block, which accepts PDFs (`application/pdf`) and plain text (`text/plain`). The file reference sits inside `source`. The `title`, `context` and `citations` fields are optional, and the last one enables citations.

```json
{
  "type": "document",
  "source": {"type": "file", "file_id": "file_011CNha8iCJcU1wXNR6q4V8w"},
  "title": "Document Title",
  "context": "Context about the document",
  "citations": {"enabled": true}
}
```

Markdown (.md) and .csv files are plain text already. Either can be read and placed directly in the message, or uploaded with its content type stated explicitly as `text/plain`, the MIME type that maps to `document`. In the Python SDK:

```python
uploaded = client.files.upload(
    file=("notes.md", open("notes.md", "rb"), "text/plain"),
)
```

Analysis uses the `container_upload` block, which delivers the file to the code execution tool. It covers datasets and other files whose MIME types vary, for data analysis and visualization. Its shape is flatter, with `file_id` beside `type` and no `source` object:

```json
{"type": "container_upload", "file_id": "file_011CNha8iCJcU1wXNR6q4V8w"}
```

A .csv file shows the difference well. A short table of survey comments that Claude should summarize suits the text route, either inline or as a `text/plain` upload. A year of rainfall readings that should become a chart suits `container_upload`.